**Q: The instructions I found mention a "Runs on" menu for choosing WSL in Claude Code Desktop, but they assume a centered prompt box. Mine isn't centered. Now what?**

Use the environment selector. In Claude Code Desktop on Windows, when the prompt box is anywhere other than the middle of the window, the steps are:

1. Start a new session in the Code tab.
2. Open the environment selector, which sits under the prompt box. In the earlier layout it's above the box.
3. Look under **WSL** and choose one of your installed WSL 2 distributions.

The **Runs on** menu and its **Other machines** submenu belong to the case where the prompt box is in the middle of the window. WSL 1 isn't supported in either layout.